**Q: When exactly do I stop the TTFT timer on a Claude API request where the model thinks first? At the first word of the answer?**

Stop it earlier, at the first token of any kind. Time to first token (TTFT) measures the delay from sending the request until the response starts, and a thinking token starts the response just as a text token does.

The moment you describe belongs to a separate measure, time to first visible output, which ends at the first text or the start of a tool call. When the model thinks first, that moment can come many seconds after TTFT, so log the two under different names.